**Two destinations both return `draining`, yet the Console labels them differently. How?**

*One says Draining and the other says Deleting. Amazon S3, Enterprise Frontier Safeguards.*

Compare their `removal_started` fields. In the Admin API, an Amazon S3 storage destination for Enterprise Frontier Safeguards (EFS, beta) whose `status.type` is `draining` also carries `removal_started` in its `status`. That field becomes `true` once a delete has begun, and the Claude Console then displays **Deleting**.

**Deleting** means Anthropic is finishing a delete of that storage destination, and you can't use it in that state. The other destination is plain **Draining**: no workspace uses it now, though one did, and you should keep the bucket and Anthropic's access to it.